**`cacheScope: "public"` in MCP**

`cacheScope: "public"` is a caching hint in the Model Context Protocol (MCP) indicating that a response holds no user-specific data and can be shared safely. The 2026-07-28 specification attaches a security warning to it. Servers MUST be aware that a response marked `"public"` may be shared between callers, and this holds even when the result comes from an authenticated endpoint. Requiring authentication on the endpoint does not confine a `"public"` result to the caller who requested it.